Under the Claude Code Migration Kit's dependency-map prompt, the map includes in-repo files only. Third-party, vendored and generated code are treated as neither edges nor misses. The prompt also sets rules for the script that builds the map: try it on five files and check that output by hand before running it on everything, keep it fast because it will be re-run constantly, commit it, and write the map to a known path.